**`rename_session()` in the Python Agent SDK**

`rename_session()` gives a session a new title in the Python Agent SDK by appending a custom-title entry. It is synchronous and returns `None`. Both `session_id` (the session's UUID) and `title` are required. Repeated calls are safe, and the most recent title wins. `directory` is an optional project directory path; when it is omitted, the function searches all project directories.

```python
def rename_session(
    session_id: str,
    title: str,
    directory: str | None = None,
) -> None
```